**"Configure options" vanished for one of my plugins. Bug?**

*After updating Claude Code, `/plugin` no longer shows Configure options for a plugin where I'm sure it used to appear.*

It may well be intended. In Claude Code 2.1.336 (December 3, 2026), the `/plugin` command stopped offering Configure options for plugin options that have one choice when that choice is already the default. Such an option leaves you no alternative value to pick.

One exception applies: if the plugin has command hooks, this change doesn't take effect for it, and Configure options is still offered. So check whether the plugin's options each come down to a single choice that is already the default, and whether the plugin has command hooks. Single default choices and no command hooks would explain what you see.